**Q: Threat modeling in Pi Security's Claude plugin: which tools?**

Three tools in the Pi Security plugin for Claude concern threat models, and each name continues with `app` or `apps` after `pi_threat_model_`:

```
pi_threat_model_app_get
pi_threat_model_app_section_get
pi_threat_model_apps_list
```

One is a list tool with the plural `apps`. The other two are get tools, and `pi_threat_model_app_section_get` differs from `pi_threat_model_app_get` by the added word `section`. No threat model tool in the plugin's list ends in `_create` or `_upload`; the three names end only in `_get` or `_list`.